**We operate Claude Code self-hosted runners and want better monitoring. Did anything arrive in December 2026 for health checks, metrics or catching misconfiguration early?**

Claude Code 2.1.341, released December 9, 2026, added several things to the self-hosted runner. For health checks, it introduced the `--health-host 127.0.0.1` option and a `/readyz` page on the orchestrator. For monitoring, it added metrics for refused model requests and for how sessions are released. To surface misconfiguration, the runner gained startup warnings in two situations: when hooks can't run, and when the host config can't be read.